**Q: My Claude project has a lot of documents, and I assumed I'd have to start deleting files once I got near the context window limit. Is that right?**

Nearing that limit doesn't force you to start deleting. When a project's knowledge approaches the context window limit, Claude automatically enables RAG mode. RAG stands for retrieval-augmented generation: Claude switches to searching the project knowledge, meaning the documents you uploaded, and pulls in only what is relevant to your request. This expands the project's capacity by up to 10x while maintaining response quality. You don't have to turn the mode on yourself. The expansion is "up to" 10x, so capacity grows considerably but still has a ceiling.